**Keeping RBAC Group membership in Terraform**

To record in Terraform that a particular User belongs to an RBAC (role-based access control) Group in an Anthropic organization, a configuration uses the Anthropic Terraform provider. Running `terraform init` installs it from the Terraform Registry for any configuration that sets `source = "anthropics/anthropic"`. Anthropic describes it as beta pre-release software and warns that breaking changes may occur. Among the provider's resources, the one that stands for a User's membership in a group is named `anthropic_beta_rbac_group_member`.